**Sending whole manuals and photos in one request**

A repair-shop tool helps technicians diagnose commercial dishwashers. Its developer chops each service manual into small fragments, and runs photos of control panels through a separate captioning step before anything reaches Claude.

With Claude Sonnet 5 (`claude-sonnet-5`), both workarounds deserve a second look. The model has a context window of 1M tokens, roughly 555k words on the current tokenizer, so a manual that fits within it can be sent whole. It also accepts images as input alongside text, so the technician's photo can go to the model directly with the question.

Two limits apply on the way out. Claude Sonnet 5 produces text only, so it can describe a fix in words but does not return an image. Its maximum output is 128K tokens on the synchronous Messages API. Claude Sonnet 5 is a legacy model that is still available.